Where should the keys live, and what must be ready before a user enters a call? A backend engineer, Kwame, asks this while supporting a colleague's Mac app for remote music lessons built on the Zoom Video SDK.

The Video SDK macOS runbook in the partner-built Zoom plugin for Claude lists three requirements in its credentials check. The app credentials, which are the SDK Key and Secret, are stored server-side. The session JWT token is generated by the backend. The session fields `sessionName`, `userName` and the role type are resolved before the join.

For Kwame this means that the Key and Secret stay on his server and that his backend issues the token. The same runbook traces an immediate join failure to an invalid or expired token or a session field mismatch, so these items matter early.